**Why `haiku` disappears from the Claude Code model picker**

If the bare `haiku` alias vanishes from `/model` after adding a model from Amazon Bedrock's Mantle endpoint, the cause is merge behavior. When two entries resolve to one model family, as the alias and the Mantle ID `anthropic.claude-haiku-4-5` do, only the more specific one survives. The fix is to add version prefixes or full IDs for the wanted versions to `availableModels`:

```json
{
  "availableModels": ["opus", "sonnet", "claude-haiku-4-5", "anthropic.claude-haiku-4-5"]
}
```

Swap the last entry for a Mantle ID granted to the account.